# Floors and ceilings: how far five settings can move on self-hosted Claude Managed Agents

Before you propose a new value for a self-hosted Claude Managed Agents server, check how much room the setting has. Three of the ceilings below depend on `store.backend`, which can be `memory` or `postgres`. A workflow run is a run that an agent starts under dynamic workflows, and it starts agents of its own.

| Setting | Minimum | Default | Maximum on `memory` | Maximum on `postgres` |
| --- | --- | --- | --- | --- |
| `workflows.max_open_runs` | `1` | `10` | `10` | `10` |
| `workflows.max_agents_per_run` | `1` | `1000` | `2000` | `10000` |
| `workflows.max_live_threads_per_run` | `1` | `64` | `128` | `2000` |
| `workflows.max_live_threads` | `1` | `128` | `128` | `2000` |

**No room upward.** `workflows.max_open_runs` (`CMA_WORKFLOWS__MAX_OPEN_RUNS`) ships at its ceiling, so the only change available is a reduction. A session that has reached the limit is refused another run. On `memory`, `workflows.max_live_threads`, which counts the simultaneous agents of all of a session's runs, also ships at its ceiling.

**Some room upward.** `workflows.max_agents_per_run` (`CMA_WORKFLOWS__MAX_AGENTS_PER_RUN`) is the total that one run can start. It can double on `memory` and grow tenfold on `postgres`, and a run that asks for more than the value ends in an error. `workflows.max_live_threads_per_run` counts one run's simultaneous agents, and agents beyond it wait.

**A floor on a duration.** The fifth setting, `scheduler.claim_poll_interval` (`CMA_SCHEDULER__CLAIM_POLL_INTERVAL`), applies only on `postgres`. It sets how often a server with a free turn slot checks the database for waiting work. You can shorten it from the default of `1s`, but not below `50ms`.